Complaints that "the calendar thing is broken" keep reaching a hospital supplier's help desk, and the on-call technician wants to sort them by cause without phoning each person.

Claude Desktop on 3P sends a `builtin_m365_call` event to the organization's OTLP collector for each approved tool call to the local Microsoft 365 connector, its on-device server for Microsoft Graph, provided `otlpDesktopLogLevel` is `info` or `debug`. Grouping by the event's `status` attribute does the sorting:

* `ok`, `error`, or `cancelled` gives the outcome of the call.
* `user_disconnected` means no tool ran and the user isn't signed in to the connector.
* `respawn_failed` means no tool ran and the app couldn't start or reach the connector.

The last two values separate people who need to sign in from devices where the connector itself is unavailable.